To look at an MCP tunnel's page while diagnosing a problem in Claude Enterprise, ask someone who is an Owner or a Primary Owner of the organization. That person signs in to claude.ai, goes to the organization's settings and picks the tunnel there. The menu path is **Organization settings > Tunnels**, and the direct link is https://claude.ai/admin-settings/tunnels.